The web team and the mobile team at a grocery-delivery company send Claude a byte-identical substitution guide, each from its own workspace on Microsoft Foundry. Reuse is lower than the combined traffic suggests, and the engineers have started rewriting the prompt.

The prompt may be fine. Claude's prompt cache has an isolation boundary that depends on the platform:

- **Per workspace:** the Claude API, Claude Platform on AWS, Microsoft Foundry
- **Per organization:** Amazon Bedrock, Google Cloud
- **Across organizations:** never shared, on any platform

On Microsoft Foundry, each of the two workspaces writes and reads a separate entry for the same text, which lowers the hit rate, meaning the share of requests served from cache. Workspace layout is worth checking before the prompt gets blamed. Sending both teams' requests from a single workspace lets them use one entry.